**Keeping a long-running agent authorized**

An agent whose work outlasts its OAuth token has to obtain a renewed one or it's cut off when the token expires. On self-hosted Claude Managed Agents, renewal depends on a step that you take on the server. Identify the host that serves the OAuth token endpoint and allow it, because OAuth token refresh works only with an allowed host.